"Set us up" is the instruction that starts configuration of Anthropic's manufacturing plugin once it is installed. In response, Claude asks about the systems the team uses, runs tests on the connectors and tells the team which skills cannot yet run in full. These starting steps are for users on Team or Enterprise plans who install Claude for Manufacturing.